A cloud engineer named Tomasz sees activity in his company's Claude logs that arrived through a cloud gateway, and he wants each entry tagged with the cloud account behind it. So far he has been guessing from IP addresses.

The Compliance API's `GET /v1/compliance/activities` response already holds the answer. When an activity's `actor` is a `federated_actor` (an outside identity asserted by a trusted provider), its `provider` object names the asserting party, which for a cloud provider is the account the organization is bound to:

- `aws` carries `account_id` and `signed_principal`, the AWS-signed ARN of the IAM principal that requested the token.
- `azure` carries `subscription_id`.
- `gcp` carries `project_number`.

Tomasz switches on `provider.type` and copies the matching field into his tag. On AWS entries he also records `signed_principal`, which tells him which IAM principal asked for the token.